**Q: I've always assumed you must strip thinking blocks before handing a conversation to another Claude model. Isn't that the safe approach?**

It does harm. The Claude API already leaves out any `thinking` block that the current model cannot read, so your harness has no filtering to do. Stripping blocks on a switch, or rebuilding the history from what each model was shown, counts as an edit and causes a prefix break: the content before a replayed thinking block no longer matches what its signature recorded. When blocks are removed from the middle, the break is labeled `predecessor_missing`. The reasoning is also gone for good when the conversation returns to the model that wrote it. Remove the stripping code and send every model the same `messages` with thinking blocks intact.